A graduate student named Oyelaran added the general research tools to Claude, then went looking for the genetics and protein tools and could not find them in the same group.

Claude Science divides its plugins into two sets. The plugin named **Claude Science** is in the **Claude Science: Research and analysis** set. Every other plugin is in **Claude Science: Life sciences**: Biomedical literature, Gene and protein lookup, Protein structure, Protein design, Small molecules, Human genetics, Cancer genomics, Gene regulation, Single cell, Pathways, Omics datasets, and Drug research.

Oyelaran had only the first set. For Human genetics and Protein structure, he needs **Claude Science: Life sciences**. A colleague who only wants the **Claude Science** plugin, which runs code on data and makes figures, finds it in **Claude Science: Research and analysis**.